**Lab exercise: write a `SKILL.md` body and predict Claude's commands**

*Background.* An Agent Skill is a directory on a virtual machine, inside a code execution environment that gives Claude filesystem access, bash commands and code execution. The agent's virtual machine offers Bash, Python and Node.js, and its file system holds directories such as `skills/bigquery/`, `skills/docx/`, `skills/nda-review/` and `skills/pdf/`. On the Messages API, Skills run in the code execution tool's container, so requests must include that tool.

*Step 1.* Below the YAML frontmatter of a PDF Skill's `SKILL.md`, enter this body, which includes a Python snippet:

````markdown
# PDF Processing

## Quick start

Use pdfplumber to extract text from PDFs:

```python
import pdfplumber

with pdfplumber.open("document.pdf") as pdf:
    text = pdf.pages[0].extract_text()
```

For advanced form filling, see [FORMS.md](FORMS.md).
````

This body is Level 2 of the Skill: procedural knowledge such as workflows, best practices and guidance, with a token cost under 5k.

*Step 2.* Predict what happens for each request.

- **"Rename these variables."** The request doesn't match the Skill's description, so the Skill isn't triggered and the body stays out of context.
- **"Pull the text from this PDF."** The match triggers the Skill. One bash command reads `SKILL.md` into the context window, and the quick start covers the job.
- **"Fill out this PDF form."** After reading `SKILL.md`, Claude follows the Markdown link with an additional bash command that reads `FORMS.md`. A database schema referenced in the instructions would be read the same way.

*Step 3.* Suppose the instructions also mention an executable script. Claude treats it differently from a Markdown file: it runs the script through bash and receives the output alone.